A 7.7% saving that vanishes as pauses become more common is a weak basis for a caching strategy. On Claude Sonnet 5, Anthropic saw that saving against the 1-hour prompt cache when 5% of a triage job's turns were paused. Doubling the share to 10% brought the costs roughly level, and pausing 6 minutes or longer ahead of each turn made the method the more expensive option. These figures describe keep-alive requests, which use `max_tokens: 1` to refresh the 5-minute cache on the Claude API.